Two goals shape credential planning for a Claude Enterprise MCP tunnel with installs of the tunnel stack in more than one place. One is to revoke a single install's access without disconnecting the rest, which calls for keeping a credential separate. The other is to stay under the tunnel's cap of two certificate authorities (CAs) so that a replacement fits, which calls for holding a credential in common. The separate one is the connect token, issued per install. The common one is your own CA, shared between clusters.